The internal-investigation skill of Anthropic's employment-legal plugin, in the claude-for-legal repository, asks at intake for the investigation type so that it can suggest the right sources checklist. It offers five choices. HR covers harassment, discrimination and retaliation. Financial misconduct covers expense fraud, procurement irregularities and embezzlement. Executive misconduct covers COI (conflict of interest), undisclosed relationships and governance failures. Whistleblower covers retaliation for protected activity. Other asks for a brief description.